**Q: We'd like staff to keep Claude for Intune but lose the regular Claude iPhone and Android apps. Is there a middle option, or is it all or nothing?**

There is a middle option. A Claude organization's "Mobile app restriction" setting offers three choices:

- "No restriction" blocks none of Claude's mobile apps.
- "Block unmanaged apps" blocks apps such as Claude for iOS and Claude for Android and leaves Claude for Intune unblocked.
- "Block all mobile apps" blocks those apps and Claude for Intune too.

Pick "Block unmanaged apps" for your case. In the Compliance API feed (`GET /v1/compliance/activities`), `ClaudeOrganizationSettingsUpdated` activities describe this setting with two update types: `managed_mobile_apps_enabled` for Claude for Intune and `public_mobile_apps_enabled` for the others. In both, false means blocked, and true or null means not blocked.